**Entra ID and Microsoft 365 sign-in keys in Claude Desktop**

*Which Claude Desktop settings choose the Entra ID sign-in flow and control the Microsoft 365 broker, and what values did they launch with?*

Both enum keys arrived in Claude Desktop v1.19367.0 on 2026-07-07. The MDM key `inferenceFoundryAuthFlow` selects the Entra ID sign-in flow and launched with `device-code` or `browser`. The MDM key `microsoftAuthBroker` controls the Microsoft 365 native sign-in broker and launched with `auto` or `disabled`. The JSON paths are `inference.credential.authFlow` and `authentication.microsoftAuthBroker`:

```json
{
  "inference": {
    "credential": {
      "authFlow": "device-code"
    }
  },
  "authentication": {
    "microsoftAuthBroker": "auto"
  }
}
```

This example picks the device-code flow and sets the broker to `auto`.